**How to Prepare a Claude Desktop Rollout on AWS, Google Cloud, or Microsoft Foundry**

These steps draw on the deployment controls that Anthropic described on June 22, 2026, for administrators deploying Claude Desktop across an organization.

1. **Open the deployment guide.** Anthropic's guide for admins walks through SSO (single sign-on), policy templates, and pre-rollout validation. You can also contact your account team, and Anthropic will help plan the rollout.

2. **Set up sign-in.** Employees use the same work account that they use for everything else. The supported options are IAM Identity Center, Workforce Identity Federation, Microsoft Entra ID, or any OIDC (OpenID Connect) provider such as Okta. This arrangement leaves no shared keys to rotate and puts no cloud credentials on end-user machines.

3. **Validate before anyone sees the app.** Test every connector, confirm which Claude models your provider serves, and verify the connection. All three checks can be done ahead of rollout. A model guard also keeps routing on Claude even if a setting is misconfigured, and this includes GovCloud.

4. **Export and push your policies.** The setup UI exports policy templates, which you then distribute through Intune, GPO, or Jamf, as you would for any app that you already manage.

5. **Use the offline installer where there is no outside network.** Air-gapped environments, which are cut off from external networks, are covered by an offline installer.